**Automatic context management and usage limits**

Automatic context management is the feature, available on paid Claude plans with code execution enabled, in which Claude summarizes earlier messages as a conversation approaches the context window limit. It has a cost for the user's allowance: longer conversations that trigger it use more of the usage limit. So while the feature lets most conversations continue indefinitely, those long conversations draw more heavily on the plan's usage.